On Claude Platform, Apple Foundation Models is a beta feature for every model. The Claude API offers it through the Messages API, where the status is beta and the coverage is all models. Developers use the feature by way of the Claude for Foundation Models Swift package, which targets the server-side language model API that arrived in the OS 27 betas of Apple's Foundation Models framework. Its APIs might change during the beta.